**I already ran `/web-setup` in Claude Code, so my repo should be ready for a GitHub trigger on my scheduled task, shouldn't it?**

Running `/web-setup` isn't enough. That CLI command grants repository access for cloning, but it neither installs the Claude GitHub App nor turns on webhook delivery.

A GitHub trigger on a Claude Code cloud scheduled task (formerly a routine, in research preview) needs the Claude GitHub App installed on the repository whose events you're subscribing to. The requirement is the same whether you set up the trigger on the web or from the CLI. In the web UI, you're prompted to install the app if it's missing. If you work from the CLI, install it beforehand from https://github.com/apps/claude.